An engineer building an internal help desk tool wants employees to click a button that tests their network for Zoom. He needs two kinds of output: measurements while the test is running and a finished report when it ends. He wonders whether that takes two separate calls.

One call in the Zoom Probe SDK (`@zoom/probesdk`) gives both. The Comprehensive Network Diagnostic Pattern, an example in the Zoom plugin in Anthropic's knowledge-work-plugins repository, runs the diagnostic with `startToDiagnose` on a `Prober` instance:

```javascript
const report = await prober.startToDiagnose(jsUrl, wasmUrl, config, (stats) => {
  statsHistory.push(stats);
});
```

The four arguments are `jsUrl`, `wasmUrl`, a config object and a callback. The callback receives `stats` objects during the run, which covers his live measurements. In the example it appends them to an array named `statsHistory`. Awaiting the call yields the final report, which covers the finished result.